**What's an "annotation artifact" in an eval, and how would I spot one in my multiple-choice set for Claude?**

It's a surface pattern that lets a trivial baseline score well without solving the task. Question length, keywords and option order are typical carriers. In a multiple-choice set, for example, the correct option might sit in the same position most of the time.

To detect one, score a baseline that does no real work: a no-op, or a majority-class baseline that always returns the most frequent label. Compare its result with chance. If it lands well above chance, the eval is partly measuring the artifact, and a model's score on it can't be read purely as skill at the task.